One file for formatting standards, another for user preferences, a third for past mistakes: this is the advised shape for what an agent keeps across Claude Managed Agents sessions, many small focused files in preference to a handful of big ones. There is room for up to 10,000 such documents, and each can be no larger than 100 kB (about 25k tokens). These are the limits of a memory store, a beta feature, and each document in it is called a memory.